**I want to swap the storage bucket for just one region on a user profile that uses Claude on Google Cloud's Agent Platform. I'm assuming I have to resend every control and every region, or the ones I skip get cleared. Is that right?**

No, you can send only what you're changing. The beta Claude API endpoint Update Google-Managed Data Controls keeps any control or region that you leave out of the request exactly as it was.

```
POST /v1/user_profiles/{user_profile_id}/providers/google/data_controls
```

With this POST request you can turn a control on or off, or change the encryption key or storage bucket set for a region. For your case, include the one region with its new bucket, and the profile's other regions and controls stay unchanged.